**Header is set, token is `null`**

*First week with fallback credit on Claude. I wrote a tiny test prompt, sent `fallback-credit-2026-07-01`, got a refusal, and the token came back `null`. Should my code treat that as a failure and stop?*

No need to stop. When a refusal has no token, send the retry without one.

The likeliest explanation for `null` is that the refused request read nothing from the cache. That's the most common cause in this beta, though it isn't the only condition that decides whether a refusal gets a token. Check whether your test request had any cache read.

A `null` value differs from a field that's absent altogether. An absent field points to the beta not being sent on the first request.